If a program under the GNU General Public License version 3 proves defective, the user assumes the cost of any necessary servicing, repair or correction, and the whole risk of its quality and performance rests with that user. The program comes "as is" with no express or implied warranty, merchantability and fitness for a particular purpose included, as far as applicable law permits and unless something else is stated in writing. These terms form section 15, the Disclaimer of Warranty, which the anthropics/skills third-party notices include for FFmpeg 7.0.2.